**Five values to store for a Zoom MCP setup**

Five values cover the credentials for the Zoom MCP (Model Context Protocol) setup described by the partner-built Zoom plugin's OAuth guide. The Zoom app's client ID goes in `ZOOM_CLIENT_ID` and its client secret in `ZOOM_CLIENT_SECRET`. The access token for the main connector goes in `ZOOM_MCP_ACCESS_TOKEN`, the Docs access token in `ZOOM_DOCS_MCP_ACCESS_TOKEN`, and the refresh token in `ZOOM_REFRESH_TOKEN`.

```bash
ZOOM_CLIENT_ID=your_client_id
ZOOM_CLIENT_SECRET=your_client_secret
ZOOM_MCP_ACCESS_TOKEN=your_access_token
ZOOM_DOCS_MCP_ACCESS_TOKEN=your_docs_access_token
ZOOM_REFRESH_TOKEN=your_refresh_token
```